At Rekha Campbell's company, a policy lets hooks come from plugins only. After upgrading Claude Code, she notices that a skill she uses in her main conversation, one that carries its own hooks, no longer has the tool permissions listed in its `allowed-tools`.

This is intended behavior in Claude Code 2.1.304. Under a policy that allows hooks from plugins only, a skill used in the main conversation whose hooks are kept out no longer gets its `allowed-tools`. Three conditions line up in Rekha's case: the plugins-only hook policy is in force, the skill runs in the main conversation, and the policy has excluded the skill's hooks. When all three hold, the skill's `allowed-tools` are not applied along with it.